An operator asking about business performance should receive four things from the merchant agent: a takeaway that can be acted on, the figure supporting that takeaway, the comparison on which it depends, and a statement of which data reads produced it. That is the stated aim of `performance-insights`, the skill that guides the back-office merchant agent in explaining performance in Anthropic's GitHub repository anthropics/commerce-agents.